After a header upgrade, a calendar assistant sometimes fails to show its reply. The display code takes `content[0]` of each response and assumes that it is the answer, and the failures line up with turns where a newly connected MCP server came into play.

The cause is the beta `mcp-client-2026-09-15`, available on the Claude API and Claude Models on Google Cloud (Anthropic managed). When the API fetches an MCP server's tool list for a response, that response starts with one `mcp_tool_listing` block per server fetched. Two servers fetched means two such blocks ahead of everything else. Code that reads `content[0]` must skip them, as in this Python over the response's `content` parsed as JSON:

```python
blocks = [b for b in content if b["type"] != "mcp_tool_listing"]
```

The filter is for reading only. The assistant message goes back into the history as it came, listing blocks included.